**Q: I put my key in `.env.example` like the file seemed to want, but the Agent SDK workshop still says "ANTHROPIC_API_KEY is not set". What gives?**

`.env.example` is only a template, so the key has to go in a file named `.env`. In Anthropic's anthropics/agent-sdk-workshop repository, create it by copying the template, then edit the copy:

```bash
cp .env.example .env
```

The causes of this error, from most likely down, begin with never having created `.env` at all. Second is your situation: editing `.env.example` instead of `.env`. Third is location. `.env` loads from the repo root, so if you moved it elsewhere, the agents won't find it. Once the file is in place, run `./workshop check` to verify that the key is set.